**Q: I installed the Zoom plugin for Claude. Does it cover Zoom Events tickets and on-demand video, or only live sessions?**

It covers both. The Zoom plugin, a partner-built Claude plugin in Anthropic's knowledge-work-plugins GitHub repository, includes a Zoom Events API reference at `skills/rest-api/references/events.md`. For tickets and video, it lists four groups of operations:

- Tickets: five operations
- Video On-Demand: nine operations
- Video On-Demand Registrations: four operations
- Videos: two operations

Every path in these groups is relative to the base URL `https://api.zoom.us/v2`. The reference mirrors the official Zoom API Hub OpenAPI document for Events and is meant for endpoint discovery. Scope names are defined per operation, so the reference advises checking the API Hub operation page for the exact scopes before implementing a call.